`npx promptfoo@latest view` shows evaluation outputs in the Promptfoo UI viewer. In the Retrieval Augmented Generation (RAG) cookbook of Anthropic's claude-cookbooks repository, it is an additional way to look at results, since the terminal already prints the results for each row in the dataset when an evaluation is complete. Promptfoo can also write results to an output file in many formats.

```
npx promptfoo@latest view
```